Translators, court reporters, document-review vendors, and e-discovery platforms all see lawyers' material, yet they are non-adversaries bound to confidentiality. Anthropic places lawyers' use of Claude on that footing, as a June 2026 opinion that is not legal advice: disclosure to such a vendor waives neither of two protections. Material a lawyer prepares in anticipation of litigation stays under the work-product doctrine, and confidential exchanges between lawyer and client about legal advice stay under attorney-client privilege.